Ravi, a performance tester at an online marketplace, floods a test gateway with traffic ahead of a rollout. The log warns that too many requests are open, yet none of his requests seem to be held back, and he suspects a faulty test.

Both observations are expected when Claude apps gateway runs a load test with `load_test_mode`. Normally each replica, one running copy of the gateway, sends at most 256 requests upstream at once by default, and extra requests wait for a free slot. With `load_test_mode`, requests don't wait at this limit. A replica still logs the warning containing `client requests are open`, at most once a minute, while it has more requests open than the limit.

Ravi can use the warning to see when his load passed the limit, keeping in mind that his timings leave out that wait.